Correlating telemetry by session ID never worked evenly across Model Context Protocol (MCP) clients. With a client that scoped sessions per tool call, each event landed in a separate bucket. With a client that did not resume, each restart severed the link between earlier and later activity. Traces, logs and rate limits now need a different key, typically a request-level correlation ID or the authenticated principal, such as an API key or bearer token subject. SEP-2567, the sessionless MCP proposal created on 2026-03-11, calls for this move.